# How to get a credential for the Claude Admin API and what it can do with API keys

The Admin API manages organization members, workspaces, invites, and API keys in code. Before calling it, work out which credential your organization type uses.

## Step 1: Identify the organization type

The two types are Claude Console organizations and Claude Enterprise (claude.ai) organizations. A Claude Enterprise organization does not use a Console Admin API key. It authenticates with an Enterprise Admin API key, which is created in claude.ai.

## Step 2: In a Console organization, check your role

You need the admin organization role for either of these actions:

- Creating a Console Admin API key, which starts with `sk-ant-admin...`.
- Signing in with the `org:admin` scope to obtain an access token.

Holding the `developer` role is not enough for these two actions, even though that role can manage API keys.

## Step 3: Confirm which organization the credential belongs to

The `/v1/organizations/me` endpoint returns the organization tied to the credential in use. With the Python SDK, the call looks like this:

```python
client = anthropic.Anthropic()

organization = client.organization.retrieve()

print(f"id: {organization.id}")
print(f"name: {organization.name}")
```

## Step 4: Plan key management around the limits

In a Claude Console organization, the Admin API offers three operations on existing API keys: reading them, renaming them, and changing their status. It has no way to create one. Any new API key has to be made in the Claude Console, so a script can audit or rename keys only after someone has created them there.